A site reliability engineer at a video streaming company is looking at a latency alert that posted to Slack a while ago. He needs to know whether it's still firing and whether one region or one build is responsible.

For the `claude-tag-oncall` plugin in Anthropic's `anthropics/claude-tag-plugins` repository, those answers depend on a metrics/monitoring connection to Datadog, Grafana, CloudWatch or New Relic, which a workspace admin sets up for Claude. It unlocks live monitor state and thresholds instead of stale alert text. It allows a signal to be split by service, region or version. It also provides the series behind every chart, plus deploy and event overlays.

Once it's connected, he can reply in the alert's thread with "@Claude is this alert real?" and the investigation can use the live monitor, not only the earlier post.